**Connector use is low in our Claude Enterprise analytics. Where do I look?**

Check your connector scope, meaning what you decided connectors are allowed to do when you planned the rollout. The question is whether that scope allows connectors to create value in members' workflows. Connector use is a depth signal, so it reflects how much members rely on Claude. Specifically, it tells you which of your organization's tools matter and how much Claude acts inside them. A low figure is a diagnostic that points you toward scope as the thing to review, and it doesn't establish the cause until you've looked.